**Asking Claude a question about a picture in Python**

A picture and a question about it fit in a single user message. Anthropic's example lists the picture ahead of the question, whose wording refers to "the above image." That two-block list becomes the message's `content`, and the Python SDK sends it to the Messages API through `messages.create`. Below, `image_data` is a base64-encoded JPEG string and the model is `claude-opus-5-6`.

```python
import anthropic

content = [
    {
        "type": "image",
        "source": {"type": "base64", "media_type": "image/jpeg", "data": image_data},
    },
    {"type": "text", "text": "What is in the above image?"},
]

message = anthropic.Anthropic().messages.create(
    model="claude-opus-5-6",
    max_tokens=1024,
    messages=[{"role": "user", "content": content}],
)
```